**Self-confirmation risk on cloud-hosted workers**

Hosting your own worker on a cloud platform opens another way for an agent's script to approve a call that was meant to wait for you. The script only needs calls that can use the worker's AWS or Google Cloud credentials. The fix is placement: tool calls must be unable to reach either the credentials or the cloud metadata server. The rule covers self-hosted workers serving async tools, the script-based tool calls in the Claude Managed Agents beta (`managed-agents-2026-04-01`).